**The single-agent-loop skill and its six hand-off commands**

The `single-agent-loop` skill, in Anthropic's GitHub repository `anthropics/single-agent-loop-kit`, moves a multi-agent system toward one agent loop with skills and tools, one measured change at a time. Its instructions are split into step files, from `steps/00-audit.md` to `steps/05-upkeep.md`, and the steps hand off to six commands where those do the job better than the skill's own text:

```
/claude-api build-eval
/claude-api hillclimb
/claude-api prompt-audit
/claude-api cost-optimize
/skill-creator
/skill-doctor
```

The repository is a reference implementation that is not maintained and does not accept contributions.